Apple's Hide My Email gives a Claude account created with it an @privaterelay.appleid.com address. To log in on another device, the user enters that address and clicks "Continue with email" on Claude, Claude Desktop or Claude Mobile. Apple forwards the secure login link to the inbox set in the Hide My Email settings, and the user clicks "Sign in with Claude.ai" in that email. If nothing appears, the user should check that forwarding is on and goes to an inbox they can open.